**My understanding is that the Ruby client for Claude sleeps for one fixed interval and looks only at status codes before trying again. Correct?**

Neither part is right. The Anthropic Ruby SDK reads two response headers, and each has its own job.

`x-should-retry` answers whether to try again. It is either `true` or `false`, and when a response includes it, the SDK obeys it instead of the status code.

`retry-after` answers how long to pause. Between attempts, the SDK waits as long as this header says. When `retry-after` doesn't supply the wait, the SDK uses a short exponential backoff, meaning a pause that grows from one attempt to the next rather than staying fixed.

The status code matters when `x-should-retry` is absent: 408, 409, 429 and 5xx responses are retried by default.